MSIX is the format of the Claude Desktop package for Windows in Claude for Government deployments; the package is neither an MSI nor an EXE. When a management system deploys it, an MSIX package installs without prompts, and it takes no vendor-specific switches. An organization whose software intake process names MSI or EXE packages specifically should confirm that the process accepts MSIX.